The lead-finder skill in Anthropic's Small Business plugin has a rule for companies where no contact can be found: Claude keeps the company on the list and marks the contact as unknown. Its sourcing guide puts it this way: "Do not drop a good-fit company because the name is missing — the owner may already know them." The owner here is the small business owner for whom the list is built.